**`citations` on `web_fetch_20250910`**

`citations` is an optional parameter on the web fetch tool `web_fetch_20250910` in the Claude API beta Messages endpoint (`POST /v1/messages`). It holds the citations configuration for the documents that the tool fetches, and its value is a `BetaCitationsConfigParam` or null. Citations are disabled by default, so a definition with only `type` and `name` has them turned off.